An employee's name or a piece of evidence added to your answer will become part of the Safety Case, like anything else you share there, and Anthropic doesn't need either one, nor the Transcripts. In the Enterprise Frontier Safeguards beta, the answer reports whether you found a violation of policy. Sending it is your confirmation that the investigation happened, the cause is known and, for a violation, steps were taken against a repeat. This answer is called the Safety Case Response.